A freelance copywriter understands that a brand's personality should stay fixed while its delivery shifts, but wants to see both applied to real formats before drafting for a client. The voice-constant-tone-flexes reference in the Brand Voice plugin for Claude Cowork, by Tribe AI, works through two examples using its sample voice constants, the brand's fixed traits. A cold outreach email activates Confident (lead with a strong value claim), Direct (get to the point in sentence one) and Approachable (don't sound like a robot), with Medium formality, High energy and Low technical depth. An enterprise proposal activates Data-driven (evidence for every claim), Confident (strong positioning without hedging) and Innovative (a forward-thinking approach), with High formality, Medium energy and High technical depth. Confident appears in both, expressed differently in each.